To see how a plugin marketplace's latest synchronization turned out, look for one of six outcomes: `success`, `in_progress`, or one of four failures, `failed_auth`, `failed_content`, `failed_limits` and `failed_transient`. Outcomes the API has yet to name appear as stored. Null means no synchronization has been attempted, which is permanently the case for `manual` marketplaces with uploaded Plugins. The Anthropic Terraform provider puts this result in `sync_status`, on each item of the `anthropic_beta_plugin_marketplaces` data source.